An event coordinator is writing invitations for guests abroad. The note to a city official needs to sound formal, the message to volunteers should feel relaxed, and her own draft has clumsy sentences and a few mistakes. She wants to know whether a translation tool can help with the wording too, or whether it only swaps one language for another.

The DeepL plugin for Claude goes beyond translation. According to its marketplace listing, it lets users control formality and tone, and rephrase or correct their writing, all from chat. Formality and tone control suits the two different audiences, while rephrasing and correction deal with the rough draft. The plugin's tool list includes `rephrase-text` and `correct-text` alongside `translate-text`. The coordinator can therefore do the translating, the rewording and the fixing in one Claude conversation.